**Why Retail AI Programs Stall: Anthropic's Diagnosis**

In the claude.com article that introduced its Enterprise AI Transformation Guide for Retail, Anthropic opened with a blunt observation: most enterprise AI initiatives "start strong and stall fast." The company said it had spent the past year working with retail organizations at different points along that path. Some were stuck in what it called "pilot purgatory," while others were scaling AI across thousands of employees.

Retailers, in Anthropic's account, approach AI under a familiar squeeze. Margins are thin and customer expectations keep climbing. The pressure to automate runs directly into the need to preserve the quality of service.

Spending plans were not in short supply. Anthropic cited a PwC report that 88% of executives planned to increase AI investment that year. Its argument, however, was that investment alone is not the bottleneck, and it named three other obstacles.

The first is technical. Retail technology stacks are fragmented across e-commerce, point-of-sale (POS), inventory and customer relationship management (CRM) systems, and these were not designed to work together. The second is financial: demand moves in seasonal cycles, which makes return on investment (ROI) hard to model. The third concerns people, because teams that understand both retail operations and AI capabilities are hard to find and harder to keep.

According to Anthropic, the organizations making progress have stopped treating these three obstacles as reasons to wait.